**A Claude Code plugin that a colleague wrote gives me `Invalid MCP server config` with `has an invalid MCP url`. I keep hunting for a setting I missed. Which one is it?**

You haven't missed a setting, because the fault lies in the plugin's own configuration. Two errors after `Invalid MCP server config for "<server>"` mean this: `has an invalid MCP url`, and `headersHelper for MCP server '<server>' references ${user_config.*}`.

Since the plugin isn't yours, report the error to its author. If you get either error on a plugin you wrote yourself, fix the `url` or the `headersHelper` in your plugin's MCP configuration, depending on which one the message names.